A legal operations manager is setting up tools for her team and asks how the assistant knows which policies exist and who owns each one. She also hopes that finished drafts won't be cluttered with setup remarks.

The `/policy-redraft` skill in the regulatory-legal plugin of Anthropic's claude-for-legal repository reads the policy library index and the policy owners from one configuration file:

```
~/.claude/plugins/config/claude-for-legal/regulatory-legal/CLAUDE.md
```

When a value the skill needs is empty or still reads `[PLACEHOLDER]`, it applies a fallback. A missing owner leads to a remark in the reviewer note, while an empty library, if the gap names no specific policy, leads to a request for the policy text. When the values are filled in, Claude is instructed to say nothing about config at all.